At an architecture firm, the security lead, Tomás, is working through a what-if exercise: suppose someone takes over an employee's signed-in Claude session. How long could that session stay usable? By default a Claude session remains active as long as the user stays active, so he has no fixed number to write down.

Shortened session length gives him one. This session security setting helps protect an organization by limiting how long a compromised session could remain valid. It caps session length for all users, who must sign in again after the selected period even if they have been using Claude throughout.

The firm is on an Enterprise plan, where Tomás can turn it on as an Owner, a Primary Owner, or a member with a custom role that has Identity & Access set to "Can manage." Console Admins can set it for Console accounts.